testing-strategies.md is a reference file in the command-development skill, which is part of the plugin-dev plugin in Anthropic's claude-plugins-official GitHub repository. Its path is `plugins/plugin-dev/skills/command-development/references/testing-strategies.md`. The file collects strategies for testing Claude Code slash commands before they are deployed and distributed. According to its overview, testing makes sure that commands work correctly, handle edge cases and provide a good user experience, and a systematic approach "catches issues early and builds confidence in command reliability."